**Q: Blog post template in Anthropic's marketing plugin: what parts, what lengths?**

The plugin's `content-creation` skill divides a blog post into five parts:

1. **Headline:** clear and benefit-driven, containing the primary keyword, with a target of 60 characters or less for search engine optimization (SEO).
2. **Introduction:** 100-150 words.
3. **Body:** 3-5 sections.
4. **Conclusion:** 75-100 words that summarize the key takeaways, reinforce the main message and include a call to action.
5. **Meta description:** under 160 characters, containing the primary keyword and written to compel the click.

The primary keyword is the main search term chosen for the piece.